**Blocking a domain in one Slack channel while it's allowed more widely (Claude Tag)**

A domain allowed on Claude Tag's **Slack** scope, which spans all connected workspaces, can still be blocked in a single channel, since a narrower block beats a wider allow. A block also wins a tie, when a domain entry or connector at its own scope allows the domain. It wins as well if nothing but the environment's network access setting allows the domain. In each case Agent Proxy blocks the covered requests it receives. The exception is Claude's built-in fetch tool in Anthropic-hosted environments, whose pages follow the network access setting.